**Q: I'm new to Claude Cowork. Where do I hook up things like Google Drive or Slack, and who decides what Claude gets to see?**

Go to Customize → Connectors in Claude Cowork. Connectors let Cowork work directly with your systems, which makes it more powerful. In vendor negotiation prep, for example, the Google Drive connector can pull a signed agreement from your procurement folder, Brex can supply current spend with the vendor, and Slack can supply stakeholder asks from a vendor channel. As for who decides: you do. Permissions and access for the tools you connect are under your control.